Whether a Claude Managed Agents agent has been archived can be checked in Terraform by testing one value for null: null means it is not archived, and otherwise the value tells when archiving happened. That value is `archived_at` on the Anthropic provider's `anthropic_beta_agent` data source. The same data source supplies two RFC 3339 timestamps, named `created_at` and `updated_at`.

```hcl
output "is_archived" {
  value = data.anthropic_beta_agent.example.archived_at != null
}
```